Priya leads a small data team and wants one catalog from which her colleagues can install the team's Claude Code plugins. She needs to know the minimum that the catalog file must contain.

A Claude Code plugin marketplace is defined by `marketplace.json`, saved at `.claude-plugin/marketplace.json`. Three top-level fields are required: `name`, a string; `owner`, an object describing the maintainer; and `plugins`, an array of plugin entries. Inside `owner`, only `name` is mandatory, while `email` and `url` are optional.

```json
{
  "name": "data-team",
  "owner": { "name": "Priya Nair" },
  "plugins": [
    { "name": "sql-helper", "source": "./plugins/sql-helper" }
  ]
}
```

Claude Code validates each entry in `plugins` separately. If a colleague later adds a malformed entry, that one invalid entry does not make the whole marketplace fail.